**Q: Claude opened a local HTML report in Claude Desktop's Code preview. Web content didn't load, links did nothing, and once things loaded, an embedded site showed me as signed out. How do I get it working?**

These limits came with Claude Desktop v6.28899.2 (2026-11-19), which changed local file previews in Code. When Claude opened a file, the preview loaded web content and followed links only after you chose Load web content or opened the file yourself, so do one of those. The signed-out state is expected: sites that an HTML or SVG file embeds or calls were changed to show as signed out.

The same release stopped Claude from running code in a PDF, picture or video, and Claude only looks at PDFs.